"It's signed by Anthropic, so it's the newest one, right?" asks a junior engineer at a dental-lab software vendor. He pulled three hashes out of the container registry, ran the signature check, and saw it pass.

For an MCP tunnel in Claude Enterprise, the answer is no. Older releases were signed too, and they pass the same check. The signature check can't tell him that a release is current.

He should read four values from the MCP tunnel releases page and not from the registry: the chart version, the chart digest, the gateway digest, and the client digest. Every digest begins with `sha256:`. These values replace placeholders such as `<chart-digest>`, `<gateway-digest>`, and `<client-digest>` in the cosign verification commands. The later install commands take the same version and digests, so the release that he deploys is the one that he verified.